After a mistaken update locks people out of a Claude organization whose IP allowlist is on, there are three ways to recover. An admin or owner can correct the list on the settings page. A credential that can replace the list through the beta Admin API can correct it from an address that stayed on the list. Anthropic support is the last resort. Where the settings page opens is reported in `enforcement.admin_access.type`: `listed_addresses_only` restricts it to listed addresses, while `any_address` allows any address, provided the page is available to the organization. Try `any_address` from an unlisted address before you count on it.